**Delivered settings that apply for one Claude Code run without approval**

Settings that would otherwise trigger the security approval dialog usually take effect for a single run when Claude Code has no means of asking, as long as they came from a gateway or from an organization that satisfies the machine's `forceLoginOrgUUID` and `allowedAdminConsoleOrgUUIDs` conditions. No approval is recorded, and caching usually doesn't happen, which forces a fresh fetch on the following run. This is how non-interactive runs treat server-managed settings: the desktop app's Code tab, the VS Code extension's chat panel, Agent SDK sessions and `claude -p` are examples.